**Q: So I built this little picker widget for my MCP server, and all the thumbnails from an external CDN come up broken. What am I missing?**

Two things block those images in an MCP-app widget: the default `img-src` rules of the iframe's Content Security Policy (CSP), and the referrer policies that many CDNs use to stop hotlinking. The remedy given by the `build-mcp-app` skill in Anthropic's `mcp-server-dev` plugin moves the download to the server. Fetch each image in the tool handler, convert it to a `data:` URL, and ship that URL in the tool result payload. For any URL that stays un-inlined, add `referrerpolicy="no-referrer"` to the `<img>` element as a fallback.